**Q: We run the Claude Code self-hosted runner orchestrator. How do we let in-progress work finish when the process is told to terminate?**

Use `--shutdown-drain-sec`, a flag that Claude Code 2.1.299 added to `claude self-hosted-runner orchestrator`. It takes a number of seconds:

```bash
claude self-hosted-runner orchestrator --shutdown-drain-sec <seconds>
```

When the orchestrator receives SIGTERM, it stops polling. It then gives two kinds of work time to complete: the poll that is already in flight, and any spawn hooks that are still running. The value you pass is an upper bound, so they get up to that many seconds to finish.